An in-house lawyer, Beatriz, works for a software firm that has a parent company and a sister company under the same owner. The firm wants to contribute code to Anthropic's Terraform provider, and she needs to know who the signing party is and how the related companies are treated.

Section 1 of the Anthropic Terraform project's Individual Contributor License Agreement (CLA) v2.2 defines this. "You" (or "Your") means the copyright owner, or the legal entity authorized by the copyright owner, that is making the agreement with Anthropic, PBC. For legal entities, the definition groups related companies together. The entity making a contribution and all other entities that control it, are controlled by it, or are under common control with it are considered a single Contributor. Beatriz's firm, its controlling parent and its sister company count as one.